Testing a billing integration without affecting live customers is what sandbox workspaces are for, and one plugin in the Claude marketplace says it supports them. That plugin is BillingMart's MCP server, which by its listing's account also relies on BillingMart's first-party API as it links Claude to a user's workspace.